**One of our customer-owned storage buckets shows `status.last_checked_at` from three days ago, and no webhook came. Problem?**

Report it. When `status.last_checked_at` is more than 2 days old, tell your Anthropic account team. The check runs daily, and the timestamp stops moving when a check reaches no result.

This is one of two things to look at when catching up on missed storage events from organization webhooks (beta on the Claude API). List your buckets and review each one the daily check covers. The other signal is `status.healthy`: if it's `false`, respond as you would to a storage event. Tell your account team at once (one time per failure), follow the steps for a bucket that stops working, and get the bucket again about a day after `status.last_checked_at`.